The documentation workflow in Claude Code runs in four prompts: identify undocumented code, generate comments, improve them, and verify them. Example prompts are "find functions without proper JSDoc comments in the auth module", "add JSDoc comments to the undocumented functions in auth.js", "improve the generated documentation with more context and examples", and "check if the documentation follows our project standards". It helps to name the style wanted (JSDoc, docstrings and so on), ask for examples, and request coverage of public APIs, interfaces and complex logic.